**One of my session threads told another thread that a cleanup was approved. Does that carry the same weight as me saying it?**

It doesn't. The `auto` permission policy in Claude Managed Agents (beta) weighs your intent when it evaluates a call, and intent comes from what you post in `user.message` events. Such a message can lead the server to allow a call it would otherwise deny.

Messages between session threads aren't counted as intent, and neither are tool results, fetched webpages, or MCP server responses. They aren't invisible, though: the server can read them as part of the session, and their content can influence a later decision.

Even your own message has limits, because the server evaluates some calls as high-risk no matter who asks for them.